**Decision guide: the criteria TRY applied when it chose Claude Enterprise**

TRY, a Norwegian advertising and marketing group, evaluated several AI solutions before selecting Claude Enterprise. Anthropic's case study of TRY records the factors behind that choice. They are set out here as questions, each followed by TRY's answer as the case study reports it.

**What problem has to be solved?** TRY's clients increasingly wanted faster turnaround and more comprehensive deliverables. At the same time, proposal writing, research and routine tasks were taking up the time of its creative staff.

**Will the tool suit the culture?** TRY's culture was entrepreneurial, which meant that any solution had to enhance the teams' creative autonomy and not constrain it.

**Is the output good enough for client-facing work?** In TRY's own evaluation of Claude Enterprise, output quality and reliability stood out. TRY judged the responses more nuanced, creative and trustworthy for client-facing work than those of the other models it tested. The case study does not name the model versions that were compared.

**Can it handle confidential material?** TRY works with confidential client information, so it considered enterprise-grade security essential.

**Can several departments use it?** TRY's departments have different creative and strategic needs, and adaptability across diverse use cases counted in Claude's favor.

**What is the vendor like to work with?** The case study says this is what distinguished Claude from competitors for TRY. Anthropic took a collaborative approach to implementation and ongoing support, and that offered potential for a strategic partnership in line with TRY's entrepreneurial culture and its focus on quality over quantity.